An image, a text file, an archive, an email attached to another email, or a cloud link is not individually checked for a blocked Microsoft Purview label in Claude for Excel, PowerPoint, Word, or Outlook. Someone who expects an archive to be screened the way an attached PDF or current-format Office file is screened should know that it has no check of its own. These five types sit outside sensitivity label blocking, the Enterprise plan feature for members signed in with a Claude organization account.